"I can't find the switch," a developer writes to a colleague. She is building a wedding-planning assistant on the Messages API and wants Claude to read the caterer menus that couples link, cap how many it opens, and cite what it quotes. She has been searching for top-level request fields.

The feature is the web fetch tool, and both the switch and its settings live in one place. Adding a `web_fetch` entry to the request's `tools` array enables it. Options such as `max_uses`, `citations`, `max_content_tokens` and domain lists go on that same entry. In Python:

```python
client = anthropic.Anthropic()

response = client.messages.create(
    model="claude-opus-5-6",
    max_tokens=4096,
    messages=[{"role": "user", "content": "Summarize https://example.com/menu"}],
    tools=[
        {
            "type": "web_fetch_20250910",
            "name": "web_fetch",
            "max_uses": 5,
            "citations": {"enabled": True},
        }
    ],
)
```

Managed Agents differs: web fetch is on by default in its agent toolset.